**Q: We've always isolated workloads on Claude Platform with workspaces. Surely that's sufficient for keeping employee usage apart from customer traffic under EFS?**

It isn't. To offer Enterprise Frontier Safeguards (EFS) to customers, your company needs the boundary at the organization level: one organization for customers' traffic and another for your own internal use of Claude. Two workspaces inside the same organization don't meet the requirement.

The Verification Portal (portal.anthropic.com) can help with the second organization. The setup steps on its **Enterprise Frontier Safeguards** card can either create an internal organization or link one you already have. Decide which organization that should be ahead of time, since the link can't be undone after it's made.